After a marina's IT contractor shifted the berth-booking tool server to port 8443, the developer updated the address in the agent and left the stored login alone, recalling that ports are ignored. The agent's calls stopped carrying a token.

Only default ports are ignored. Claude Managed Agents pairs a vault credential with an MCP (Model Context Protocol) server by comparing the credential's `mcp_server_url` to the server's URL after normalizing them: scheme and host are lowercased, and default ports and trailing slashes are stripped. Against a credential for `https://berths.example.com/mcp`:

- `HTTPS://Berths.Example.com/mcp` matches.
- `https://berths.example.com:443/mcp/` matches.
- `https://berths.example.com:8443/mcp` does not, because the port is non-default.
- `https://api.berths.example.com/mcp` does not, because the subdomain differs.
- `https://berths.example.com/tools` does not, because the path differs.

With no match, the connection is attempted unauthenticated. The marina's vault needs a credential whose `mcp_server_url` includes `:8443`.